**No errors at all from Claude Opus 4.6 with `"type": "enabled"`, so I've marked thinking as "nothing to do" in our tech-debt tracker. Fair?**

Reopen that ticket. Setting `thinking.type` to `"enabled"` in a Claude API request selects extended thinking, the mode where you give Claude a fixed `budget_tokens`. On Claude Opus 4.6 and Claude Sonnet 4.6 that mode is deprecated. Requests still succeed, which is why your logs look clean, but these are requests that should be migrated.

The replacement is adaptive thinking: remove `budget_tokens`, set `thinking.type` to `"adaptive"`, and set the depth with `output_config.effort`. You can make the change without leaving Claude Opus 4.6. It also clears a later obstacle, because Claude 4.7 and later models return a 400 error for `"enabled"`.